**Q: What would the code look like for getting a Zoom S2S token only when I actually need a new one?**

The oauth skill of the partner-built Zoom plugin, in Anthropic's knowledge-work-plugins repository, gives a JavaScript `getToken` example for S2S (server-to-server) OAuth and Chatbot tokens, with the request arguments elided:

```javascript
const redis = require('redis');
const client = redis.createClient();

const getToken = async () => {
  let token = await client.get('zoom_access_token');

  if (!token) {
    const response = await axios.post('https://zoom.us/oauth/token', ...);
    const { access_token, expires_in } = response.data;

    await client.setex('zoom_access_token', expires_in - 10, access_token);

    token = access_token;
  }

  return token;
};
```

It checks Redis first with `client.get('zoom_access_token')`. Only when nothing is cached does it POST to `https://zoom.us/oauth/token`, read `access_token` and `expires_in` from the response, and cache the token.